An engineer maintains an internal catalog of AI features for a software agency. A new entry covers a scheduling assistant on Claude Opus 5.5 that checks a calendar, thinks about the conflicts it finds and then proposes a slot. The catalog template has standard fields for data handling status and for the endpoint that the status covers.

The assistant's mid-task reasoning is interleaved thinking, which means thinking between tool calls. It is HIPAA eligible. It is also eligible for zero data retention, where restrictions apply to Covered Models. Both statuses apply to one listed endpoint:

```text
/v1/messages
```

The engineer enters "Eligible" in the HIPAA field and "Eligible (restrictions apply to Covered Models)" in the zero data retention field. The endpoint field gets `/v1/messages`, because no other endpoint is named for interleaved thinking's data handling eligibility.